**Self-test: who decides which tools Claude sees?**

For each scenario on the Claude API, pick tool search or mid-conversation tool changes. Tool search is a server-side tool that lets Claude discover tools in a large library without loading every definition. Mid-conversation tool changes are a beta feature (header `inline-tools-2026-09-15` or `mid-conversation-tool-changes-2026-07-01`; not available on Claude Sonnet 5) in which the application appends a system message holding `tool_addition` or `tool_removal` blocks.

1. An internal assistant has hundreds of tools, and any one question needs only a few.
2. A travel agent moves from "planning" to "booking" after the user presses a confirm button.
3. A database finishes provisioning halfway through a session, and its query tool becomes usable.
4. A user's trial ends during a chat, and the export tool has to go away.
5. A developer handles case 4 by deleting nothing but rewriting the export tool's description in `tools[]` to say "do not use."

**Answers**

1. Tool search. Claude is the one working out what is relevant.
2. Mid-conversation changes. A mode switch is the application's decision.
3. Mid-conversation changes, using `tool_addition`, because a resource became available.
4. Mid-conversation changes, using `tool_removal` to revoke the capability. The message must sit immediately before an assistant message or last in `messages`:

```python
{"role": "system", "content": [
    {"type": "tool_removal", "tool": {"type": "tool_reference", "name": "export_report"}},
]}
```

5. This is a mistake. Editing the `tools[]` entry restarts the prompt cache and invalidates earlier thinking blocks. On Claude Opus 5.6, Claude Sonnet 5.6, Claude Fable 5.2 and Claude Mythos 5.2, sending those blocks back returns a 400, and other models may do the same.